The Privacy Currency Watch in Anthropic's privacy-legal plugin, last verified on 2026-05-10, gives response timelines for DSARs (data subject access requests). Under CCPA, California's privacy law, the window is 45 days plus a 45-day extension with notice. Under GDPR, it is 1 month plus a 2-month extension. The file says that other states vary, so the specific state's window has to be verified, and it warns that the plugin's defaults may be out of date for the newest states.